**Design question: upload each document once and reference it later, or just pass its web address? This is for Claude through `AnthropicVertex` in Python.**

Neither approach is available there. `AnthropicVertex` is the Python SDK client for Claude Models on Google Cloud (Google managed), and that offering lists two unsupported input sources: the Files API, and URL sources for images and documents. Uploading through the Files API is out, and so is pointing Claude at a URL for an image or a document.

As you plan how those inputs reach the model, account for Agent Platform's 30 MB limit on request payloads. Large documents or many images might hit it before the token limit.